The Managed Agents MCP server quickstart (`mcp-server-typescript` in Anthropic's claude-quickstarts) is registered with Claude Desktop on macOS by editing `~/Library/Application Support/Claude/claude_desktop_config.json` and restarting Desktop. The entry uses absolute paths to `bun` and `src/server.ts`. Desktop does not read the shell's environment or `.env`, so the values go in the `env` block:

```json
{
  "mcpServers": {
    "managed-agents": {
      "command": "/absolute/path/to/bun",
      "args": ["run", "/absolute/path/to/managed-agents/mcp-server-typescript/src/server.ts"],
      "env": {
        "ANTHROPIC_API_KEY": "<your key>",
        "CLAUDE_ENVIRONMENT_ID": "<from step 1>"
      }
    }
  }
}
```

The `<from step 1>` placeholder stands for the environment ID created earlier from `environment.yaml`.